**I upgraded a classic Claude project to the new kind. What carried over, and how do I tell if something got left behind?**

You now have two projects. The new one, the public beta kind in which Claude coordinates work by starting a thread per task, holds copies of the original's instructions, files, and memory. To see what didn't come across, open the `UPGRADE-NOTES.md` file in the new project, which lists anything that was skipped.

Your original classic project, the threadless kind from claude.ai chat and Cowork, wasn't deleted or overwritten. The upgrade archived it, and you can bring it back from its page with the **Restore** button.